Adding test users, publishing, making changes, and deleting are the actions that a developer has for testing, releasing, and maintaining an app on Claude Platform. These four are available for an app that uses Linked billing, a feature of Claude Platform OAuth. Anthropic groups them under testing and publishing an app. Developers planning a release should account for the beta status of Claude Platform OAuth, which is prerelease software that might not be fit for production and whose behavior, parameters, and endpoints remain subject to change.